**Throw or return when a page renders broken?**

*I'm building a UI-checking tool with `betaZodTool`. When the layout is wrong I capture a PNG, and I'd like the model to look at it. Semantically it's a failure, so I throw, right?*

Return it. The Claude API refuses a tool error result whose content is anything other than a string or text blocks, which rules out putting an image in a `ToolError` (the Anthropic TypeScript SDK's beta class for reporting tool failures). To let the model see the picture, have `run` return it as an image block:

```typescript
run: async (input) => {
  const result = await takeScreenshot(input.url); // your own function
  return [
    {
      type: "image",
      source: { type: "base64", data: result.screenshot, media_type: "image/png" }
    }
  ];
}
```

Save `ToolError` for failures that you can describe in text, such as an invalid URL.